Geologists at a mining company run their core-sample agent in sandboxes on company hardware, using a self-hosted environment in Claude Managed Agents. An engineer browsing a sandbox finds the agent's long-term notes as ordinary files and assumes the folder is a live view of remote storage.

It is a downloaded copy. The notes belong to a memory store (beta), a collection of text documents that persists across sessions. On self-hosted sandboxes, the store's directory is not a live mount. The company's environment worker downloads each attached store into the sandbox before the agent's tools run, then keeps that copy in sync with the store.

Platform choice matters for this setup. On Claude Platform on AWS, sessions on self-hosted environments can't attach memory stores. Claude Models on Google Cloud (Anthropic managed) doesn't support memory stores for such sessions either.